**Porting the unthreaded setting to another language**

A team moving a Claude agent from Python to another SDK needs new names for the setting that lets the thread helper (message threads, beta) go on without `thread` after an unsupported request. Go code assigns `BetaMessageThreadUnsupportedRequestBehaviorContinueUnthreaded` to `UnsupportedRequestBehavior`. C# shares that option name and uses `ContinueUnthreaded`. Java pairs `CONTINUE_UNTHREADED` with `unsupportedRequestBehavior`, the camel-case option name that TypeScript and PHP also use. Ruby writes the value as `:continue_unthreaded`. All of these correspond to `unsupported_request_behavior` set to `continue_unthreaded`.